**I patched the code that was rewriting history, then stopped sending `"drop_block"`, and the old Claude chats broke again. What step did I skip?**

The invalid thinking blocks are still in those saved histories. A saved conversation keeps the change even after your code is fixed, and the Claude API's beta setting `prefix_mismatch_behavior: "drop_block"` only drops the blocks from each request, leaving your stored copy as it was. To stop sending it, delete the blocks that it drops; a response's `input_transformations` array lists each one. Keep the thinking that Claude has produced since then. The conversation then passes with `"error"`, as long as nothing else has changed. Keep sending the `thinking-binding-controls-2026-08-01` beta header with that setting.